**Q: If I run the readiness check in OpenAI Ads Optimizer before launching, it will go in and fix my account setup for me, correct?**

That is mistaken. The `ads-readiness-audit` skill in OpenAI Ads Optimizer by Automations.app, a Claude marketplace plugin, works "without account changes," in the words of its listing. Its job is assessment. For ChatGPT Ads, it looks at four things: eligibility, setup, billing readiness and campaign launch dependencies. If the audit points to a gap in your setup or billing readiness, the skill itself leaves the account as it was. Automations.app offers the plugin as a set of independent educational skills, not affiliated with or endorsed by OpenAI.